**Triaging two eval failures on an Agent Skill. One: `SKILL.md` points to a template that isn't in the folder. Two: Claude skipped the validation step. Same category?**

They belong to different evaluation dimensions. The missing template is an isolation behavior failure. That check asks whether the Skill works correctly on its own, and referencing files that don't exist in the Skill's directory is a typical way to fail it. The skipped validation step falls under instruction following, which measures whether Claude follows the Skill's instructions accurately. Claude using the wrong libraries is logged under instruction following too. Record them separately, since each dimension is its own approval gate alongside triggering accuracy, coexistence and output quality.